Dana, a technical lead, was surprised late in her last project by problems nobody had listed at kickoff. Before her team commits to a date for a new Zoom app, she wants the likely trouble spots on the table.

The Zoom plugin for Claude, a partner-built plugin in Anthropic's knowledge-work-plugins repository, has a planning skill named plan-zoom-integration, and the fifth step of its workflow addresses her concern. It tells Claude to call out hard risks early and names them:

- OAuth setup
- webhook verification
- SDK environment limits
- marketplace review
- MCP client constraints

The skill joins these with "or," so the list names candidate risks for a Zoom integration. In the plan Dana receives, risks appear in the output together with open questions and the immediate next action.